**Plan: attach a throwaway Azure key to our Claude workspace to test, then swap in the real one next week. Any problem with that?**

Yes, the swap isn't possible. Attaching a customer-managed encryption key (CMEK) to a Claude Platform workspace can't be undone: you can't remove the key from the workspace, and you can't replace it with another. Claude Enterprise has the same rule at the organization level, where a key that has been added can be neither removed nor replaced.

Discarding the throwaway key afterward would be worse. If the key is deleted from Azure Key Vault, Anthropic can't recover the data it protects. Attach only a key you intend to keep for that workspace or organization.